An event ticketing company wants Claude to produce a nightly XML summary with one revenue figure and an entry per show. The number of shows changes each night. The developer has tried explaining the nesting in a paragraph of prose, and the tag names drift between runs.

Showing the layout removes the guesswork. The prompt says "Structure the report like this:" and then gives a full template. Placeholder values such as `$0.00` and `Show Name` indicate what belongs in each element, and `...` marks an element that repeats:

```text
Generate tonight's ticket sales report.

Structure the report like this:

<report>
    <summary>
        <metric name="total_revenue">$0.00</metric>
        <metric name="tickets_sold">0</metric>
    </summary>
    <shows>
        <show>
            <name>Show Name</name>
            <revenue>$0.00</revenue>
        </show>
        ...
    </shows>
</report>
```

Claude then fills in the template, replacing the placeholders with values and repeating the `<show>` block where the `...` stands.